The Spotify plugin for Claude includes two abilities concerned with playback location. Users can see where Spotify is currently playing, and they can switch devices to continue listening. Its listing in the Claude marketplace on claude.com presents these as a way to "keep listening wherever you are," in addition to the plugin's music, podcast and audiobook discovery.